The 401 `authentication_error` that the Claude Compliance API returns for a key has three possible messages:

```text
API key is invalid.
API key has been deactivated.
API key has expired.
```

The first means the value sent matches no usable key. The second means the key was disabled or deleted. The third means a Console Admin API key has passed its expiration date.